**Does Anthropic's Financial Analysis Solution work with Excel and PowerPoint directly? I heard it does, but I'd like to confirm before we plan around it.**

Yes. One of the specialized tools in Anthropic's Financial Analysis Solution (FAS), its foundation for financial services AI agents, is called Native Office Integration. With it, agents can manipulate Excel models directly and generate PowerPoint presentations. Anthropic describes the benefit as eliminating manual data transfer between AI insights and deliverables: the agent works on the Excel model itself and produces the slides, rather than handing back output that a person must copy into a spreadsheet or deck.